Getting Claude Code to suggest language server plugins again takes an edit to its own configuration file. The **LSP plugin recommendation** dialog, which offers to install code intelligence plugins, goes away after five ignored appearances or after a choice of **Disable all LSP recommendations**. Whichever of those happened, open `~/.claude.json` and delete two keys: `lspRecommendationIgnoredCount` and `lspRecommendationDisabled`.